An engineer at a logistics company wants the internal assistant's answers to point back to the passages they rest on. His team already runs its models through a cloud provider, and he needs to know where such a feature is offered.

Anthropic's Citations feature has Claude reference the exact sentences and passages it draws on from supplied documents. In the announcement dated June 23, 2025, Citations was generally available in two places: the Anthropic API and Google Cloud's Vertex AI. An update dated June 30, 2025 added a third, saying that Citations was now available in Amazon Bedrock. As of that update, the engineer could use the feature whether his team called the Anthropic API directly, worked on Vertex AI, or worked in Amazon Bedrock.